# Scopes in the Claude Compliance API

Anthropic's Compliance API divides access into scopes, which are named permissions that a key carries. When a valid key lacks a scope that an endpoint accepts, the API answers with HTTP 403 and the error type `permission_error`.

User content falls under `read:compliance_user_data`. This scope governs reads from the chats, messages, files, artifacts, projects, sessions, organization users, user preferences and group-members endpoints. The read-only audit scope `read:org_audit` opens them as well. A key that holds only the Activity Feed scope receives this message:

```text
Missing required scopes. Got: ['read:compliance_activities'] Needed one of: ['read:compliance_user_data', 'read:org_audit']
```

Key type matters here. A Console Admin API key (`sk-ant-admin01-...`) made on the Admin keys page of the Claude Console can't hold `read:compliance_user_data`. The remedy is a Compliance Access Key (`sk-ant-api01-...`) created in claude.ai with that scope selected. When the Activity Feed is all that the caller wants, the Admin key should call `GET /v1/compliance/activities` instead.

Organization metadata falls under `read:compliance_org_data`, and this includes `GET /v1/compliance/organizations/{organization_id}/settings`, which also accepts `read:org_audit`. An older scope, `read:compliance_org_settings`, has been retired. It grants nothing, it is unavailable at key creation, and a Compliance Access Key holding only that scope gets a 403 each time it calls the settings endpoint. Keys that already have `read:compliance_org_data` keep working.

Deletion has its own scope, `delete:compliance_user_data`, which `DELETE` calls on chats, files, projects and code artifacts require. It is kept apart from the read scope so that a read-only audit key cannot remove content. A Compliance Access Key without it gets a message ending in `Needed: ['delete:compliance_user_data']`, and the fix is a new key created with that scope.